**Three jobs the Mintlify connector is meant for**

Hana is a product manager planning next quarter's documentation work. Her list has three items: several pages went stale when a feature changed, the site's structure no longer fits a product that has grown, and an engineer needs new pages for code he is writing now. She wants to know which of these Claude could help with.

All three match the uses named for the Mintlify connector, which connects Mintlify to Claude. Its listing in the Claude marketplace describes it as suited to:

- fixing outdated pages after a product change,
- reorganizing sections as a product grows,
- drafting new content alongside the code it documents.

Behind these uses is what the listing says Claude can do once connected: search across every page, read and edit content directly, and ship changes.